An application on the Claude API that lets an operator choose the model has to know whether the chosen one accepts tool calls that stay open while work continues. It can find out in code before making the Messages API request. If the model supports async tools, the application can report a slow call as running. If not, it can send an ordinary result when the tool returns. The value to read from the Models API is:

```
capabilities.async_tools.supported
```